**`tokio::time::sleep` between Claude batch status checks**

`tokio::time::sleep(std::time::Duration::from_secs(60)).await` holds a polling loop for one minute before it asks the Claude Message Batches API about a batch again. Used with the Anthropic Rust SDK, it sits just ahead of each `batches.retrieve` call. Run `cargo add tokio --features time` first, since the wait depends on it.

```rust
while batch.processing_status != MessageBatchProcessingStatus::Ended {
    tokio::time::sleep(std::time::Duration::from_secs(60)).await;
    batch = batches.retrieve(&batch.id).await?;
}
```